Status 403 on a new `claude-opus-5-6` request can point to a missing setup step when the platform is Claude Models on Google Cloud (Google managed). Such requests keep failing until data sharing is turned on, unless the project is approved to use Claude Opus 5.6 with zero data retention (ZDR). The underlying cause is the model's 30-day data retention requirement, which also holds on cloud platforms and may mean that retention has to be switched on there.